**Writing your own retry logic for Anthropic-side faults**

A client that calls the Claude API without an SDK has to decide whether an unexpected failure internal to Anthropic's systems should be attempted again. The `x-should-retry` response header answers that: `false` means leave the request unretried. When the same error keeps coming back, save the request ID and pass it to support. This kind of failure is HTTP 500 with the type `api_error`.